**Which standards or regulations was the Access Transparency log built to meet?**

None. Anthropic provides the Access Transparency transparency log, a beta feature of the Compliance API on Claude Platform, for your information. It is neither designed nor certified to satisfy any security, privacy, or regulatory requirement. What it offers is technical: signed checkpoints and Merkle proofs that let you verify that events committed to your organization's log were not later removed or altered. Whether that capability fits obligations your organization has is a determination that rests with you as the customer. A successful verification run tells you the committed history is intact, and it carries no certification beyond that.